A desktop support engineer must clear a developer's coding session data from a Windows laptop on which the developer also works in WSL. She wants the steps in the right order.

Claude Code's `claude purge` command (v2.1.288 or later) fits. She prepares first:

1. Sign in to the computer as that developer.
2. Quit Claude Desktop completely.
3. Exit every Claude Code session in a terminal or editor. New prompts typed in a terminal session that is still open are saved after the purge.

Then she runs two commands in each environment where the developer uses Claude Code, here both Windows and WSL:

```bash
claude daemon stop --any
claude purge --all --yes
```

The first stops background sessions, and the second purges the data. Leaving off `--yes` shows the deletion plan so she can confirm it first. The purge removes most session data, not all.